Being written by a colleague does not exempt an Agent Skill from vetting: internal contributions go through the same steps as third-party ones. Reading `SKILL.md` alone is also not enough, because the reviewer must go through referenced markdown files plus bundled scripts and resources. This full read of the directory opens the enterprise review checklist, which is completed ahead of deployment.